**Checking a federation rule's workspace information**

Workspace information on a Claude API federation rule comes in three data types: one boolean, one string and one array of strings. The boolean is `applies_to_all_workspaces`, which the example sets to true. The string is `workspace_id`, and the array has the similar plural name `workspace_ids`. All three sit at the top level of the rule object in the example response of the beta List Federation Rules endpoint, `GET /v1/organizations/federation_rules`.